**"Managed Agents tutorial: iterate on a failing test suite"**

Paul Yang's April 2026 tutorial is the Claude Cookbook's entry point to the Claude Managed Agents API. It walks through creating an agent, an environment and a session, then covers file mounts and the streaming event loop. The exercise that ties these together is getting an agent to fix three planted bugs in a `calc.py` package.